**I'm listing cost savings for our Claude agent and put context editing down as a sure thing. Any objection?**

Mark it as "measure first." Context editing is a token-hygiene lever, and token hygiene generally lowers spend without lowering output quality. Context editing is a stated caveat to that rule. In Anthropic's measurements, it cost more than it saved on a short run, and on a long run it changed nothing.

Those results are internal and directional, so your workload may differ; compare cost per completed task with context editing on and off. For the top of your list, use prompt caching, which was usually the largest lever Anthropic measured and should be enabled before the others.